**I'm writing one helper that builds a content block for whatever users upload to Claude's Files API, PNG or PDF. What has to branch?**

Just the outer `type`. In a Messages API request, a PNG travels as an `"image"` content block and a PDF as a `"document"` content block. The nested `source` object is identical for the two: `{"type": "file", "file_id": ...}`, filled in with the `id` that the upload returned. In Python:

```python
def file_block(file_id, is_png):
    return {
        "type": "image" if is_png else "document",
        "source": {"type": "file", "file_id": file_id},
    }
```

Note the two levels. The block's `type` says what kind of content it is, whereas the `source`'s `type` of `"file"` says the content comes from a Files API upload. Put the result in the user message's `content` list beside your text block.